**We run the Claude Code Base Action on Amazon Bedrock, and I've been granted Claude model access in one AWS region. That's enough, right?**

Not for every model. When the Claude Code Base Action (`anthropics/claude-code-base-action`) runs on Amazon Bedrock, Bedrock automatically uses cross-region inference profiles for certain models. If your model is one of those, you have to request access to the Claude models, and be granted it, in all regions that the inference profile uses. Approval in a single region does not satisfy that condition when the profile uses others. Because the profile is applied automatically, the access requirement holds even though you never selected cross-region inference yourself.